**Can any team just swap in the new Claude Mythos ID?**

Not without checking. Eligibility depends on the organization having been verified under an Anthropic program such as the Cyber Verification Program, so access is the thing to confirm before touching a Messages API request. A team calling `claude-mythos-5` should establish that its organization has access to the newer version before it edits the ID to `claude-mythos-5-2`. That ID selects Claude Mythos 5.2, the verified-organization counterpart to Claude Fable 5.2.